**Applying the IMAP UID migration from code**

Running a schema change from code takes three steps in the email-agent demo, which lives in the anthropics/claude-agent-sdk-demos repository: open `database/emails.db`, read `database/migrations/add-imap-uid.sql` as `"utf-8"` text, and execute the SQL. In TypeScript, `readFileSync` from `"fs"` handles the reading, while the `Database` class from `"bun:sqlite"` opens the file and runs the migration through `db.exec(migration)`.

```typescript
import { Database } from "bun:sqlite";
import { readFileSync } from "fs";

const db = new Database("database/emails.db");
const migration = readFileSync("database/migrations/add-imap-uid.sql", "utf-8");
db.exec(migration);
```